`claude auth login --organization-gateway` is the terminal command that VS Code users of Claude Code run in place of `/login` for the second sign-in, the one to a gateway, proxy, or cloud provider, in an Enterprise Admin Console organization.

```text
claude auth login --organization-gateway
```

It applies when that sign-in goes through the organization's identity provider, Google, or Microsoft Entra ID. If the organization uses an Amazon Bedrock proxy, the developer then starts the conversation in VS Code again.